**What's the quickest way to change styles in Claude Code?**

*One-liner to switch response style? And how do I see which one is active?*

The `/output-style` command does both jobs. An output style sets Claude's role, tone, and response format for the session. Give the command a style name to switch:

```text
/output-style concise
```

Run it with nothing after it to get the list of styles you can pick, with the current one marked:

```text
/output-style
```

The general form is `/output-style <style>`. Claude Code saves what you pick to `.claude/settings.local.json`, and Claude uses the new style from your next message (before v2.1.251, only after `/clear` or a new session).